**Q: Can you give a concrete case where connectors and skills matter in Claude's Google Workspace add-on?**

Anthropic's example is a quarterly business review (QBR) deck for a customer. Ask for one in the Claude for Google Workspace sidebar while signed in with your Claude account, and Claude can pull the account history from Salesforce and fetch recent call notes through your Google Drive connector. Skills come in for the next round: if you save the QBR format as a skill, your team can build the following deck with the same format and the same steps. The example comes from Anthropic's October 6, 2026 announcement of the add-on's public beta.